**`tool_use_id` in a `tool_result` block**

`tool_use_id` connects a tool's output to the call that requested it. Every `tool_use` block in a Claude API response has a unique ID starting with `toolu_`, such as `toolu_01Wu8LLTT2sKTTqpVwGT65Lj`, even when one tool is called repeatedly in that response. The application copies that ID into the matching `tool_result` block. In the Claude Cookbook's Programmatic Tool Calling tutorial (November 24, 2025), the traditional Python agent on the Anthropic SDK builds one per call, where `block` is the `tool_use` block and `result` is the tool's output:

```python
tool_result = {
    "type": "tool_result",
    "tool_use_id": block.id,
    "content": str(result),
}
```